**Auto mode as the starting permission mode in Claude Code**

Auto mode, one of Claude Code's permission modes, became the starting mode for interactive terminal sessions and VS Code sessions in version 2.1.284 (September 28, 2026). The change applied on every plan and every provider, but only when no permission mode was configured. The `permissions.defaultMode` setting still overrode it, so a user who had set that value kept the mode they had chosen.